**Runbook: provisioning a batch of Slack channels for Claude Tag**

Use this procedure to apply settings to many channels through the Claude Tag API, a beta (header `experimental-claude-tag-2026-10-21`) available only to Claude Enterprise organizations. "Set up" below means that Claude Tag holds a settings record for the channel or workspace.

**Step 1: Confirm the connection.** A workspace is set up when an organization owner connects it. If the owner connected an Enterprise Grid, up to 200 of its workspaces are set up shortly afterward, so a run that starts right away may find some missing.

**Step 2: Collect Slack's IDs.** Set Up Slack Channel requires Slack's own workspace ID and channel ID for each channel.

**Step 3: Record the starting state.** Call List Slack Channels with `slack_workspace_id` and `slack_channel_id`, then sort by result:

- One item: already set up.
- Empty list: not set up under those IDs. For a channel shared with a whole Grid, consider that it might be stored under the Grid's ID.
- `404`: the workspace isn't yours, or it is a Grid workspace that isn't set up.

Expect some channels to be set up before you touch them. A person may have set one up in claude.ai, or Claude's first use there did it, typically when someone added Claude to the channel in Slack.

**Step 4: Send Set Up Slack Channel.** For an existing channel, the request returns it, applies the settings you sent and leaves the rest alone. Send only the settings that you intend to write.

**Step 5: Report.** New setups and existing channels both return `200`, so take the count of newly set up channels from Step 3, not from the status code.